`ResourceDeleteParams` holds the session ID in a request that detaches a resource from a Managed Agents session. The class lives in `com.anthropic.models.beta.sessions.resources` of the Anthropic Java SDK, and its builder takes the value through `.sessionId(...)`. It is the second argument of the beta method `client.beta().sessions().resources().delete(...)`, whose first argument is the ID of the resource being detached.

```java
import com.anthropic.models.beta.sessions.resources.ResourceDeleteParams;

client.beta().sessions().resources().delete(resource.id(), ResourceDeleteParams.builder()
    .sessionId(session.id())
    .build());
```